# Briefing: raw media classes in the Zoom Video SDK for Windows

**Scope.** This briefing summarizes the classes for receiving raw media and for supplying it, as listed in the Windows Video SDK API reference of the partner-built Zoom plugin (anthropics/knowledge-work-plugins).

**Raw data interfaces.** Audio is handled by `AudioRawData` as 16-bit PCM, and video by `YUVRawDataI420` in I420 format. `YUVProcessDataI420` is YUV processing data, and `IYUVRawDataI420Converter` is an I420 YUV converter. Video and share data travel through the pipe `IZoomVideoSDKRawDataPipe` into the sink `IZoomVideoSDKRawDataPipeDelegate`.

**Receiving frames.** An app using the Raw Data Pipe gets YUV420 frames and must render them itself. It derives a class from the sink, overrides the frame callback to convert YUV to RGB, draws with GDI, DirectX or OpenGL, and subscribes on the user's video pipe:

```cpp
class MyRenderer : public IZoomVideoSDKRawDataPipeDelegate {
    void onRawDataFrameReceived(YUVRawDataI420* data) override {
        // Convert YUV to RGB, then render with GDI/DirectX/OpenGL
    }
};

IZoomVideoSDKRawDataPipe* pipe = user->GetVideoPipe();
pipe->subscribe(ZoomVideoSDKResolution_720P, myRenderer);
```

**Virtual devices.** Three of them are described as being for injection: the virtual microphone `IZoomVideoSDKVirtualAudioMic`, the video source `IZoomVideoSDKVideoSource` and the share source `IZoomVideoSDKShareSource`. The group also has a virtual speaker, `IZoomVideoSDKVirtualAudioSpeaker`, and two preprocessing classes, `IZoomVideoSDKVideoSourcePreProcessor` for video and `IZoomVideoSDKSharePreprocessor` for share.

**Senders.** Raw data senders exist for each medium: `IZoomVideoSDKAudioSender`, `IZoomVideoSDKVideoSender` and `IZoomVideoSDKShareSender`. Share audio has its own pair, the sender `IZoomVideoSDKShareAudioSender` and the source `IZoomVideoSDKShareAudioSource`, both listed among the senders.